**Q: A coworker typed something like "@Claude !status" in Slack and got an instant canned response. Is that some special syntax?**

Yes. In Claude Tag, where you work with Claude by @-mentioning it in Slack, that form is called a command. You write `@Claude` and put one of a small set of exact words right after it, each beginning with `!`:

```text
@Claude !status
```

Claude compares your message to that word, and on a match it carries out a fixed action. It doesn't begin a normal turn the way it would for an ordinary request. The `!` word has to come immediately after the mention, and it has to be one of the exact words Claude Tag recognizes.